**Q: How can I tell which skills Claude Code pulled in from my Claude account?**

Run this command inside Claude Code:

```
/skills
```

Skills synced from your Claude account are listed under **claude.ai sync**. These are the ones enabled in your Claude settings, including any an owner provisioned for your organization.

If you don't see them, check the conditions for syncing. You need Claude Code v2.1.273 or later, signed in with the same Claude account. Nothing syncs when Claude Code is signed in with an API key or runs on a cloud provider such as Amazon Bedrock.